**Q: We're on Claude Platform on AWS. Do I still upload Skills to api.anthropic.com?**

The request for Claude Platform on AWS uses a different host, one that includes your AWS region. Create the Skill with a multipart POST to `https://aws-external-anthropic.$AWS_REGION.api.aws/v1/skills`:

```bash
curl https://aws-external-anthropic.$AWS_REGION.api.aws/v1/skills \
    -H 'Content-Type: multipart/form-data' \
    -H 'anthropic-version: 2026-10-21' \
    -H "Authorization: Bearer $ANTHROPIC_AWS_API_KEY" \
    -H "anthropic-workspace-id: $ANTHROPIC_AWS_WORKSPACE_ID" \
    -F 'files[]=@/path/to/file'
```

Compared with the direct Claude API call, the Bearer token comes from `$ANTHROPIC_AWS_API_KEY`, and the request adds an `anthropic-workspace-id` header filled from `$ANTHROPIC_AWS_WORKSPACE_ID`. The `/v1/skills` path, the `anthropic-version: 2026-10-21` header and the `files[]` form field stay the same.